# Questions users ask about the "different conversation" 400 from Claude

These answers are for support staff at products built on the Claude API with a model that has preserved thinking, such as `claude-opus-5-5` or `claude-haiku-5-5`. The error reads:

```text
messages.1.content.0: Invalid `signature` in `thinking` block. The block is bound to a different conversation. Remove the block, or set `thinking.block_binding.prefix_mismatch_behavior` to "drop_block".
```

**Did my chat get mixed up with somebody else's?**
The error doesn't say that. A thinking block holds Claude's reasoning, and the API runs a prefix check on it, which looks at the content that comes before the block. Sessions and users are never compared. "A different conversation" only means that the earlier content is different.

**What actually went wrong?**
Either something ahead of the block was altered after Claude wrote the block, or a thinking block that sat between other thinking blocks was omitted or moved. The message sometimes continues past the text above and names the part that changed, so ask for the full text.

**Will pressing retry help?**
No. A retry sends the same history, and that history still contains whatever the application's code changed. The request fails the same way each time.

**The message says to remove the block. Is that the fix?**
Deleting just the block that the message points to isn't enough, despite the wording.

**I only use this app, and I can't edit its code. What can I do?**
Start a new conversation, then report the error to whoever maintains the app. Including the complete error text gives the maintainer any detail the API supplied about the change.